The `Principal` field in the Anthropic statements of an AWS KMS key policy names the IAM role that may use the key for Claude customer-managed encryption keys (CMEK). Its value must be the role ARN that Anthropic publishes in its CMEK setup guide for AWS KMS:

```json
"Principal": {
  "AWS": "arn:aws:iam::915198916910:role/anthropic-cmek-client-us"
}
```

An ARN received by email or chat should never go into this field.